**Telling apart HTTP 400 responses when deleting a Message Batch**

If a request to delete a Message Batch through the Claude API fails with status 400, the status alone doesn't separate the endpoint's two specific errors, because they share it. Check the response body and read `error.details.error_code`. Error handling should also allow for the general HTTP errors that every method can return. The two values specific to Delete a Message Batch are `organization_on_hold` and `claude_code_key_creator_not_member`.